Letting SSH users run only the preinstalled remote server and Claude Code isn't enough on a Linux host prepared for Claude Desktop SSH remote sessions. Each such host must also let them run three system programs. One is the shell at `/bin/sh`. The other two come from `/usr/bin` or `/bin`: `readlink`, and a `stat` that supports the `-c` option, such as the GNU coreutils version.